**Q: I'm choosing between the two compliance statements in the anthropics/healthcare clinical-trial-protocol skill. My understanding is that the IRB approval language is the same in substance whichever I pick. True?**

True. Both template Statements of Compliance in the skill make the same commitments on Institutional Review Board (IRB) review. The protocol, informed consent form(s), recruitment materials and all participant materials are submitted to the IRB for review and approval.

Each template also says, "Approval of both the protocol and the consent form must be obtained before any participant is enrolled." Later changes are covered as well: any amendment to the protocol requires IRB review and approval before the changes are implemented in the study.